**Approving submissions to a Claude org library**

An admin may want users to contribute to the organization's library in Claude, but only after someone checks each item. The value "Requires review" does this: an owner, or any person whose role has Libraries set to "Can manage", must approve every submission. To block user contributions entirely the admin picks "Off", and to remove the approval step the admin picks "Open". All three are values of the Publishing setting on the Policy tab of Organization settings > Plugins & skills.